**Pre-release checklist for Claude API tool definitions**

Run through these items for every client tool, meaning a tool that your own code executes, before it ships in a Claude Messages API request.

**Placement and fields.** Is the definition inside the top-level `tools` parameter, and does it have `name`, `description` and `input_schema`?

**Name.** Does it match `^[a-zA-Z0-9_-]{1,128}$`? `book_room` and `book-room` pass. `book room` and `calendar.book` fail, because spaces and dots are outside the pattern, and so does anything longer than 128 characters.

**Description.** Spend most of the review here, because a highly detailed description affects tool performance more than anything else. Confirm that it answers four questions:

- What does the tool do?
- When should it be used, and when should it be avoided?
- What does each parameter mean, and how does it change the behavior?
- Which caveats or limits matter?

A good model to imitate is a `get_stock_price` description saying that the ticker must belong to a company on a major US exchange such as NYSE or NASDAQ, that the result is the latest trade price in USD, and that no other information about the stock or company comes back.

**Examples.** Does the tool take nested objects, optional parameters or inputs whose format matters? If so, consider adding `input_examples`, an array of sample input objects. Validate every sample against `input_schema`, since each one has to conform.

**Schema enforcement.** Does your code need arguments that always fit the schema? Put `"strict": true` in the tool definition to enable strict tool use, which makes each completed call match `input_schema`.